Arjun's deployment pipeline should close the matching Jira Cloud ticket after a release goes out, and leave a note saying so. He needs to know how a ticket gets moved from one stage to the next.

Jira calls such a move a transition. The jira-api skill in Anthropic's claude-tag-plugins repository notes that `GET /rest/api/3/issue/{keyOrId}/transitions` returns only the transitions valid from the issue's current status, so the pipeline asks first and picks an ID from the answer. Adding `expand=transitions.fields` shows which fields each transition requires.

A `POST` to the same path performs it. One request can set fields and add a comment in Atlassian Document Format (ADF), Jira's JSON text format:

```
POST /rest/api/3/issue/{keyOrId}/transitions
{"transition":{"id":"31"},"fields":{"resolution":{"name":"Done"}},"update":{"comment":[{"add":{"body":<ADF>}}]}}
```

Success returns `204`.